# MCP servers in Claude Code 2.1.352

Claude Code reaches external tools through MCP servers. The 2.1.352 release of December 17, 2026 touched four stages of working with a server: approval, sign-in, permissions and events.

**Approval.** A project can declare servers in its `.mcp.json`. The `/mcp` command was improved to list those that were still pending approval or had been rejected, along with what to do about each one.

**Sign-in.** The experimental sign-in behind `CLAUDE_CODE_ENABLE_XAA` was removed, and with it `claude mcp xaa`, `--xaa`, `oauth.xaa` and `xaaIdp`. Servers that had relied on it switched to normal OAuth sign-in, done in `/mcp`.

**Permissions.** Settings files gained deny and ask rules that target one parameter of an MCP tool. The parameter and a pattern go in parentheses after the tool name:

```json
{
  "permissions": {
    "deny": ["mcp__github__create_pull_request(repo:acme*)"]
  }
}
```

This rule concerns the `repo` parameter of the `github` server's `create_pull_request` tool, with the pattern `acme*`. The support that was added covered deny rules and ask rules.

**Events.** Subscribing to events from MCP servers had arrived a day earlier, in 2.1.349 (December 16, 2026), as an opt-in beta on Pro, Max and Ultra. Version 2.1.352 changed these subscriptions so that they stopped ending after 30 minutes in Remote Control, VS Code and Claude Desktop sessions.